A module built with the Code Modernization plugin is not proven yet in two situations: no verification file exists for it, or the module's code or tests are newer than that file. The file in question holds a per-module verdict (PROVEN, PARTLY PROVEN or NOT PROVEN) and records whether a person has signed off. It is called `VERIFICATION.md`, and the command that produces it is `/code-modernization:modernize-verify`.